**One credential for a whole catalog, and the archive it misses**

Dev administers a Claude Code plugin marketplace served from `https://plugins.example.com/marketplace.json`. He put authentication on the marketplace's `url` source so that one setting would cover everything. Most zips download fine, but one hosted at `https://registry.example.com` arrives at its server with no credentials.

Headers on a marketplace `url` source reach only archive downloads on the marketplace URL's origin. The origin is the combination of scheme, host, and port, and the second archive has a different host. Dev can give that plugin its own headers on its `marketplace.json` entry (Claude Code v2.1.238 or later).

Timing matters if he uses a `headersHelper`, a command whose printed JSON becomes the headers (also v2.1.238 or later). On the `url` source, Claude Code runs it ahead of every fetch of `marketplace.json` and ahead of every archive download on that origin, reusing a single run's output for as long as 60 seconds.